**I'm adding `thread` to an old request that uses lots of features. Will `thread_unsupported_request` give me a complete list of incompatibilities?**

No, for three reasons. On the Claude API's message threads beta (header `message-threads-2026-08-12`), that 400 code covers most unsupported requests but not all of them. The `error.details.unsupported` array that names the cause isn't always present. And a request that breaks several conditions gets an error naming only one, so another can appear after you fix the first. When present, the details look like this:

```json
"details": {
  "error_code": "thread_unsupported_request",
  "unsupported": ["cache_control"]
}
```

Either remove the named feature and try again, or keep the feature and send the full conversation without `thread`.